**Q: We looped over our whole Claude Enterprise member list to force fresh logins, and exactly one person failed. Can an owner handle that one in the UI?**

Check the error code. If it's 400 `cannot_sign_out_primary_owner`, that person is your organization's primary owner, the single member whom a `write:members` key can't reach through the beta Admin API endpoint `POST /v1/organizations/users/{user_id}/sign_out`. The UI offers no way around it: nobody in the organization can sign out the primary owner from the Members page. Ask the primary owner to open their account settings in claude.ai and sign out their own sessions there. Your loop can skip that member.